**Which jobs is the agent waiting on?**

Yuna's build assistant, written with the TypeScript Agent SDK, should show which commands hold up the conversation and which run on the side. `is_backgrounded` on the `task_started` message (`SDKTaskStartedMessage`) answers that in Agent SDK v0.3.238 or later. Claude Code sets it on `"local_agent"` (subagent) and `"local_bash"` tasks.

`true` means the task runs in the background. `false` means foreground: the tool call that started the task stays blocked until the task finishes or moves to the background. A resumed subagent always reports `true`, because Claude Code runs every resumed subagent in the background. If a foreground task is backgrounded later, no second `task_started` is sent, and the new value comes in a `task_updated` message.

```typescript
if (message.type === "system" && message.subtype === "task_updated"
    && message.patch.is_backgrounded !== undefined) {
  background.set(message.task_id, message.patch.is_backgrounded);
}
```